# SDK spelling guide for five report and name-lookup fields

Reports by project and project tag in the Usage and Cost Analytics API are in beta (header `analytics-usage-cost-2026-08-24`). The SDKs spell several related fields differently.

| API name | Java, PHP | C#, Go |
| --- | --- | --- |
| `time_bucket_width` | `timeBucketWidth` | `TimeBucketWidth` |
| `data_refreshed_at` | `dataRefreshedAt` | `DataRefreshedAt` |
| `project_name` | `projectName` | `ProjectName` |
| `starting_date` | `startingDate` | `StartingDate` |
| `ending_date` | `endingDate` | `EndingDate` |

**`time_bucket_width`.** A request that sets it receives a separate row for each period. Grouping by a further dimension has a similar effect, with a row for each combination. In both cases one project ID with one tag value can repeat across rows, and nothing is wrong.

**`data_refreshed_at`.** This timestamp is no proof of completeness. It can be later than the last day of a month, the rows can add up, and the month can still be missing usage or cost. There is no fixed date on which a month becomes final.

**`project_name`.** Get Project Usage returns it for projects whose IDs start with `chan_`. It is `null` for a private project, a deleted project, or a project that has no name. Python shows the empty value as `None`, Ruby as `nil`, Java as `Optional.empty()`, and Go as `""`. Some of these IDs might never be matched to a name.

**`starting_date` and `ending_date`.** They bound the range for Get Chat Project Usage, which supplies names for `claude_proj_` IDs. A project with no chat activity inside the range is omitted from the response. If its chat activity lies outside the range, widening the range can bring back the name. The earliest start is January 1, 2026.